A script that sets up customer-linked workspaces for Enterprise Frontier Safeguards through the Claude Platform Admin API should allow for one case that moves the work elsewhere. In that case, the Organization Admin creates the workspace in the Claude Console instead of the API, starting from the Workspaces page. The signal for it is the create-workspace request returning `baa_confirmation_required`.